**Two `code_execution` fields in the Models API response: are they duplicates?**

*I'm reading a model's capabilities before I attach the code execution tool. There's a `capabilities.code_execution` at the top, so I assume that's the flag I want?*

That's the wrong field for your check. In Claude's Models API, the top-level `capabilities.code_execution` reports whether code can call the other tools in your request. Acceptance of the code execution tool itself is reported at `capabilities.server_tools.code_execution`.

The `capabilities.server_tools` field was added on October 6, 2026. With that change, `GET /v1/models` and `GET /v1/models/{model_id}` began reporting, for each model, whether it accepts the web search tool and the code execution tool. Switch your check to the path under `server_tools` before deciding to attach the tool.